**Connecting @claude to only the services a workspace uses**

A workspace that wants the @claude agent (Claude Tag) to work with its SaaS tools can pick those tools one at a time. This is possible because each supported service, such as Salesforce, Linear or Sentry, has a plugin of its own, so the set of connected services can match the set the workspace uses. These per-service plugins are published on GitHub in the repository anthropics/claude-tag-plugins.